The prerequisites for AWS Workload Identity Federation (WIF) to the Claude API fall on both sides of the connection. On AWS, the workload must be an EKS pod, ECS task, Lambda function, or EC2 instance with an IAM role attached, and it needs the `aws` CLI or an AWS SDK available. On Anthropic's side, the person doing the setup needs permission to create service accounts, federation issuers, and federation rules in the Claude Console for the organization.